**Q: We've run integrations with accounting systems before, and I'm mapping coverage. Does the Zoho Books plugin in the Claude marketplace include tools for both taxes and customer payments, as a colleague told me?**

Your colleague is correct. For taxes, the Zoho Books plugin in the Claude marketplace provides `list_taxes` and `update_tax`. Customer payments are covered by `get_customer_payment` and `delete_customer_payment`. For a coverage map, the pairings matter: taxes have a list tool and an update tool, while customer payments have a get tool and a delete tool. Neither group shows a create tool in the listing. All four are part of the plugin's stated role of connecting MCP to Zoho Books for automated billing and finance workflows.